**Recreating `cma-server` with a 6 GiB memory limit**

`cma-server`, the Docker Compose service of self-hosted Claude Managed Agents, gets a higher event read limit from a memory limit of 6 GiB or more in `docker-compose.yml`. Wait until sessions are idle and their sandboxes have stopped, so that no session is interrupted and no unsaved memories are lost. Then, in a terminal with no `ANTHROPIC_`, `CMA_`, `SSL_CERT_`, or proxy variables set, and with the `COMPOSE_FILE` value or `-f` options that started the stack, run:

```bash
docker compose up -d --force-recreate cma-server
```

Check that `docker compose ps cma-server` shows `healthy`.